Forty scanned leases sit in a folder, and the maker of a lease-abstraction tool for property managers plans to run them all through a friend's company account to check that the friend's firm, not hers, gets the Claude bill. She assumes a trial run costs nothing.

She is testing Linked billing, a beta feature on the Claude API that lets a customer link their organization to an app so that requests can be billed to that organization. Testing it spends real money. Anthropic charges a test user's organization for every request billed to it, the same way it charges any customer. Before the app is live, each person who links must also set a monthly spend cap of $50 USD or less. She should tell her friend that the charges are real and size the lease batch to fit under the cap he chooses.